Claude Fable 5.2 shares its Messages API and tool use patterns with Claude Opus 5.5. Each of the two always thinks adaptively, and each returns a 400 error for forced tool choice, so those parts of a request carry over. The model ID does change, as this Python example shows:

```python
model = "claude-opus-5-5"  # Before
model = "claude-fable-5-2"  # After
```

Other differences, such as data retention, pricing and default effort, need separate attention.